Dmitri is automating team onboarding at a fintech startup. His script should attach a new workspace to the company's telemetry target and detach a retired one. He copied his listing call, changed the method name and left the target's ID in first position, which is the wrong argument.

In the Anthropic TypeScript SDK, the beta methods that add a workspace to a telemetry destination or remove it take the workspace ID first. Only `workspaces.list` starts with the destination ID.

```ts
const ws = client.beta.organization.telemetryDestinations.workspaces;
await ws.list(destinationID, { ...params });
await ws.add(workspaceID, { ...params });
await ws.remove(workspaceID, { ...params });
```

`add` sends POST and returns a `BetaTelemetryDestinationWorkspace`. `remove` sends DELETE and returns a `BetaDeletedTelemetryDestinationWorkspace`. Both use /v1/organizations/telemetry_destinations/{destination_id}/workspaces/{workspace_id}.